**How specific a brand asset request to Claude can be**

Exact dimensions, contact details, print specs and a description of the look can all go into one request to Claude. A request might name a 3.5" × 2" business card on 32pt cardstock with soft-touch coating, bleeds and crop marks, along with a matching 18" × 24" flyer. Those are the values in the sample prompt for the Morning Ritual coffee shop, found in the Claude Academy use case called "Create brand assets".